To keep a long route manual "warm", a ferry-dispatch helper written in Go fires a dummy request at Claude every four minutes. Real questions arrive only when a boat docks, roughly twice an hour.

The timer exists because prompt caching defaults to a TTL (time to live) of 5 minutes, which is what `anthropic.NewCacheControlEphemeralParam()` produces. The Claude Go SDK can request a 1-hour entry instead, long enough to span the gap between dockings. It is written as a struct literal with the `TTL` field set:

```go
System: []anthropic.TextBlockParam{{
    Text:         routeManual,
    CacheControl: anthropic.CacheControlEphemeralParam{TTL: anthropic.CacheControlEphemeralTTLTTL1h},
}},
```

The constant looks like a typo but is correct: `CacheControlEphemeralTTLTTL1h` contains "TTL" twice. Once the timer is removed, `resp.Usage.CacheReadInputTokens` on the next real question shows whether the cache was hit.